A Python developer who wants code to run when a Claude Agent SDK session begins or ends can't register a callback function for it. The Python `HookEvent` type has no entry for either moment, so the only hook form open to Python is a shell command hook written in a settings file, for example `.claude/settings.json`. In TypeScript the limitation doesn't exist: both events, `SessionStart` and `SessionEnd`, accept SDK callback hooks there.